MCP servers under Settings > Developer that had been stopped in Chat and Cowork began running again after the Claude Desktop update of 2026-11-19, v6.28899.2. That release restored the behavior from before 6.6395.0, in which Claude Code's managed `allowedMcpServers` and `deniedMcpServers` leave those servers alone. Extending the allow and deny lists to cover them takes one more key, placed wherever the lists are set: `desktopMcpServersListScope`, with the value `all`.